**Prompt caching for tool definitions**

Prompt caching makes the Claude API store the prefix of a request, meaning the part up to a cache point you mark, so that reading it again costs far less. Putting `cache_control` on the last tool caches the entire tool list. In Python, where `TOOLS` is the list of tool definitions, it takes one line:

```python
TOOLS[-1]["cache_control"] = {"type": "ephemeral"}
```

Changing any tool definition loses the whole cache. On Claude Sonnet 5 the prefix must be at least 1,024 tokens, or nothing is cached and no error appears.